**How do I dump all the allow/block host rules on a Claude Tag Bundle in Python? Do I handle paging myself?**

Call `list` with the Bundle's ID. The rules, called domain entries, come back as a paginated list with the newest first, and a Python `for` loop pulls further pages on its own. For one entry, call `retrieve` with the entry's `apr_` ID and pass the Bundle as `bundle_id`.

```python
import anthropic

client = anthropic.Anthropic()

domains = client.beta.organization.claude_tag.bundles.domains.list(
    "capp_011CZkZjLP1cWxj5EtMmdgbq"
)
for domain in domains:
    print(domain.id, domain.match.hosts)

domain = client.beta.organization.claude_tag.bundles.domains.retrieve(
    "apr_01Tk7mWb4XcQ9dF2yLs8Vn3e",
    bundle_id="capp_011CZkZjLP1cWxj5EtMmdgbq",
)
print(domain.match.hosts)
```

Reading requires an Enterprise Admin API key with `read:claude_tag`. The Claude Tag API is in beta and limited to Claude Enterprise organizations.